**Why does our child organization show the Compliance API as enabled?**

*Our organization sits under a parent organization. Nobody on my team switched the Compliance API on, yet the Claude API says it's enabled. I thought each org only reported its own setting?*

That isn't how it works when a parent exists. If an organization has a parent organization, the `state` returned by `GET /v1/organizations/compliance_settings` (Get Compliance Settings, a beta organization endpoint) is inherited from the parent's configuration. An `enabled` result can therefore come from the parent. The other route to `enabled` is the organization's own setting: if the Compliance API is on for that organization by itself, `state` reads `enabled` as well. Either way, the value appears in `state.type`, which is `"enabled"` or `"disabled"`.